**New lines in the first segment's voice**

Each later segment of a multi-segment video needs its own words spoken in the voice of segment 1. Seedance 2.0 R2V (reference-to-video) handles this by generating fresh native audio that matches the voice character of a reference clip. The prompt describes the scene, quotes the segment's speech, and asks for no music, no subtitles and 9:16, while the image can be reused or changed. The QuickDesign skill's voice-continuity workflow does this for segments 2..N with `quickdesign video generate`:

```bash
quickdesign video generate \
  --provider seedance \
  --reference-image <same-or-different-image> \
  --reference-audio ~/path/to/seg1-audio.mp3 \
  -p "<scene + 'The person says: \"...\"' + no-music + no-subs + 9:16>" \
  --duration 12 --resolution 1080p --aspect-ratio 9:16 \
  --wait -o segN.mp4
```